Paired with an installed and authenticated `ant` CLI, Claude Code works on Claude API resources with no custom integration code. It runs `ant` commands, parses the structured output they return, and uses the results to complete your request. Requests it can handle include:

- "List my recent agent sessions and summarize which ones errored."
- "Upload every PDF in `./reports` to the Files API and print the resulting IDs."
- "Pull the events for session `session_01...` and tell me where the agent got stuck."